**Blocking Sentry no longer stops Claude Desktop crash reports**

Organizations that had stopped Claude Desktop's crash and error reports by blocking the Sentry hosts lost that effect with v18.19841.1, released on 2026-12-01. That version moved the reports to `claude.ai`, so the Sentry block no longer caught them. A fleet with mixed versions has two destinations, because devices on earlier versions keep reporting to the Sentry hosts. The release marked this change as breaking and filed it under the configuration key `disableEssentialTelemetry`.